**Adapting an existing tool loop for programmatic tool calling**

*I've run a manual tool loop in Go against the Claude API for a long while: get a `ToolUseBlock`, run it, send the result back. After adding `AllowedCallers` to one tool, does the reply step have any new rules?*

It has two. With programmatic tool calling, where code execution calls your custom tool, the pending call still arrives as a `ToolUseBlock`, but the follow-up request is stricter.

First, it must carry the container id; without it the API rejects the request. In the Anthropic Go SDK that looks like this:

```go
Container: anthropic.MessageCreateParamsContainerUnion{OfString: anthropic.String(id)},
```

Second, the user message in that request may contain `tool_result` blocks and nothing else, so check that your loop adds no text or other blocks to that turn.